**Q: What values does `max_content_tokens` accept in Claude Managed Agents, and is it a ceiling on everything the agent downloads?**

It takes a positive integer, and it is narrower than a ceiling on everything. The setting belongs to the `web_fetch` tool and caps how much fetched *text* content enters the agent's context. Binary content such as PDFs is exempt, so a long PDF is not trimmed by this number. It also has no role on `web_search`.

Set it on the tool's entry in the `configs` array of `agent_toolset_20260401`:

```json
{
  "type": "web_fetch",
  "name": "web_fetch",
  "enabled": true,
  "max_content_tokens": 50000
}
```

When configuring the agent in the Console, enter it in the agent's **Raw** view, since the form's web tool controls cover the allow and block lists.